Getting a recipe page, guide, menu or link in bio page to interested Instagram followers involves making the page, hosting it and delivering it. A Claude marketplace listing describes a plugin that covers all three: the page lives at the user's own saypage.page address, and a follower who comments a keyword is sent it by Instagram DM, meaning direct message. That plugin is Saypage.